**The visual token limit by Claude resolution tier**

The visual token limit is a ceiling on how much an image may cost once Claude divides it into 28×28 pixel patches. The cost is `⌈width / 28⌉ × ⌈height / 28⌉`, with each factor rounded up. It may not exceed 1,568 tokens on standard-resolution-tier models or 4,784 tokens on high-resolution-tier models; an image over budget is scaled down with its aspect ratio intact. For nearly all photos and screenshots this limit, rather than the edge limit on side length, determines the resized size.